**Q: Isn't the top of the Common Room weekly prep brief limited to expiring trials, renewals and support problems?**

No, it covers more than that. The briefing guide for the Common Room plugin's weekly-prep-brief skill lists further week overview priorities, which are situations that Claude flags prominently at the top of the brief. One is expansion signals worth raising in the call. Another concerns who is in the meeting: an executive stakeholder or a new champion (an internal supporter at the account) attending. The guide also has Claude flag a champion who recently changed jobs, or competitive signals in the account. These sit alongside the trial, renewal, churn and support flags.